**Q: Supplier statuses in the Claude for Manufacturing quote-request tracker: what are they, and what does each mean?**

The supplier-quote-request skill uses six:

- `drafted`: a draft was shown, and it is not sent as far as the skill knows.
- `sent`: the buyer said they sent it, on the date they gave.
- `responded`: a bid is ingested at step 11, with its source.
- `declined`: the supplier said in writing that they will not bid, and that statement is cited.
- `no response`: the due date has passed with nothing received. This is not the same as declined.
- `extended`: the buyer gave this supplier a new due date, and both dates are recorded.